Turning thinking off is impossible on three Claude models: whichever effort level is chosen, `thinking: ['type' => 'disabled']` is answered with a 400. A fixed budget such as `['type' => 'enabled', 'budgetTokens' => N]` fails with the same status. PHP SDK callers either leave the `thinking:` argument out or pass `['type' => 'adaptive']`, which has an identical effect. The always-on models are Claude Opus 5.5, Claude Opus 5.6 and Claude Sonnet 5.6.